Nested objects, surrounding prose and multi-record answers all complicate pulling JSON from Claude Sonnet 5.5 when the format was requested in the prompt. Ignore every block except `text`. Walk the string, trying to parse wherever `{` or `[` appears, and on success resume from that value's end so inner values aren't tallied on their own. Retain the final value, or, if the answer is several consecutive values, the final run divided only by spaces, commas or line breaks. This technique is parsing the last JSON value.